On call for a language school's booking system, an engineer sees Zoom calls failing and cannot tell whether the login step or the actual request went wrong. The `ZoomS2SAuth` class, a Server-to-Server OAuth token manager in the Zoom plugin's authentication-flows guide from Anthropic's knowledge-work-plugins repository, separates the two in Node.js. A failed token request throws an error built from the `error` and `reason` fields:

```javascript
const err = await response.json();
throw new Error(`Token error: ${err.error} - ${err.reason}`);
```

A failed API call throws an error with the HTTP status and the error body:

```javascript
const err = await response.json().catch(() => ({}));
throw new Error(`Zoom API ${response.status}: ${JSON.stringify(err)}`);
```

The prefix of the message tells her which step failed. The Python version instead calls `response.raise_for_status()` from the `requests` library after both the token request and the API call.